# Append-only integration: the lasting fix for thinking block binding errors

An append-only integration adds new content at the end of a conversation and leaves earlier content alone. It is the long-term fix for the Claude API's 400 "bound to a different conversation" error on preserved-thinking models such as `claude-opus-5-5`, which arises when content before a thinking block changes. Getting there takes three steps:

1. Locate the change; the error can name it.
2. Stop making it and send an update at the end instead. Otherwise new conversations can get the error as well.
3. Give each running conversation the `system` and `tools` from its last successful request.